**Legal research and technical reasoning compared: how a Code w/ Claude 2026 session framed patent law**

Patent law is a profession going through more radical change than any other, according to the description of "Where code meets court: AI at the legal-technical frontier," a session held at Code w/ Claude 2026. The description reaches that claim by setting two uses of AI side by side and arguing that patent work needs both.

| | Legal use of AI | Technical use of AI |
|---|---|---|
| Who benefits | Lawyers | Developers |
| What AI does for them | Saves countless hours on research | Helps them reason through complex technical systems |
| Matching demand in patent law | Research that spans millions of documents | Understanding the technical intricacies of novel inventions |

Each column describes a kind of help that AI gives to one group. The session description's point is about the bottom row: it holds that patent law alone asks for both entries at once, so that large-scale document research happens while a new invention is being understood in technical detail.

That overlap is the stated cause of two outcomes. One is the degree of change in the profession. The other is a large supply of engineering problems, which the description places "at the frontier of what's possible with LLMs," meaning large language models.

The session, which dealt with applying AI to patent law, was recorded, and the recording is offered on its claude.com page.